A 3D-printer farm agent adds a tool whenever a printer comes online and withdraws it when the printer goes offline. The developer keeps a hand-written ledger of these changes in order to replay them after every history summary.

The Claude API can keep that record. Send the `inline-tools-2026-09-15` beta header on the on-demand compaction request, alongside `compact-2026-09-04`. The returned `compaction` block then lists the net tool changes of the summarized messages in a `tool_changes` field. They carry over automatically, so re-declare none of them.

Two conditions apply: the block goes back unmodified, and every request that includes it sends the `inline-tools-2026-09-15` header.

Check for the field before skipping the replay. A block without `tool_changes` carries no tool changes, so its `tool_addition` and `tool_removal` blocks must be re-declared in a `role: "system"` message directly after the new `user` turn of the first request that uses the block.